**Q: Is there a command for changing a saved `ant` profile's base URL or organization ID?**

Use `ant profile set <key> <value> --profile <name>`. A profile is a named set of settings and tokens that the `ant` CLI stores for the Claude API, and this command edits its config keys, including `workspace_id`, `base_url` and `organization_id`.

```sh
ant profile set base_url https://api.anthropic.com --profile work
ant profile set workspace_id wrkspc_01... --profile work
```

The profile must already exist, because `ant profile set` never creates one. For a new profile, run `ant auth login --profile work`, which creates it when it's missing. Editing the config also leaves previously issued credentials bound as they were, so log in again under the profile to get a token for a new target.